**Packages allowed, network otherwise limited**

An agent that condenses survey results for a city transit planner has to install a few libraries while it works. The developer wants networking limited apart from that, and wants the choice written somewhere a teammate can review it.

In Claude Managed Agents this setting belongs to the environment. The Anthropic CLI's `ant apply` (`ant` 2.18.0 or later) reads an environment from a YAML file whose content is the environment create body:

```yaml
# environments/cloud.yaml
name: summarizer-env
config: {type: cloud, networking: {type: limited, allow_package_managers: true}}
```

Here `type: cloud` selects a cloud environment, the `limited` networking type is set under `networking`, and `allow_package_managers: true` permits package managers. Running `ant apply environments/cloud.yaml` prints the plan, asks for confirmation at a terminal, creates or updates the environment, and records its ID in `claude-lock.json`.